# How a citation points back to its material: location types in the Claude API C# SDK

A citation ties a piece of Claude's answer to the passage that supports it. Different kinds of input are measured in different units, so the C# SDK has several location classes and wraps them in one union type, `TextCitation`. A union holds exactly one of its possible cases, and every entry in `TextBlock.Citations` is such a value.

Three of the cases correspond to three kinds of document. All three expose `CitedText`, the cited passage, and each adds a start and end marker in its own unit:

| Document kind | Location class | Range properties |
|---|---|---|
| Plain text | `CitationCharLocation` | `StartCharIndex`, `EndCharIndex` |
| PDF | `CitationPageLocation` | `StartPageNumber`, `EndPageNumber` |
| Custom content | `CitationContentBlockLocation` | `StartBlockIndex`, `EndBlockIndex` |

Plain text is therefore located by character, a PDF by page, and a custom content document by block. The page properties end in `Number`, whereas the character and block properties end in `Index`.

Code reaches the concrete case in one of two ways. The first is a pattern-matching `switch` on the union's `.Value`:

```csharp
switch (citation.Value)
{
    case CitationCharLocation c:
        Console.WriteLine($"chars {c.StartCharIndex}-{c.EndCharIndex}");
        break;
    case CitationPageLocation p:
        Console.WriteLine($"pages {p.StartPageNumber}-{p.EndPageNumber}");
        break;
    case CitationContentBlockLocation b:
        Console.WriteLine($"blocks {b.StartBlockIndex}-{b.EndBlockIndex}");
        break;
}
```

The second is the family of picker methods, one per case: `TryPickCitationCharLocation`, `TryPickCitationPageLocation`, `TryPickCitationContentBlockLocation`, `TryPickCitationsSearchResultLocation` and `TryPickCitationsWebSearchResultLocation`. The spelling shifts partway through that list. The three document methods use the singular `Citation`, and the two search methods use the plural `Citations`.